**Q: I don't work in sales at all. Do people use Yoodli for anything else?**

They do. Yoodli, the AI roleplay platform built on Claude, has also found traction with individuals practicing everyday communication. CTO Derek Sessions said in Anthropic's case study: "We've had users recovering from strokes, users with workplace anxiety, and users who struggle with stammers all reach out to share how Yoodli has helped them achieve their goals." He added that for these users, having a private, safe space with endless practice has been key. Professionals in healthcare and education settings use the roleplays too, preparing for emotionally complex conversations where clarity and empathy are critical.